Transport-level retries, as assessed in Model Context Protocol (MCP) proposal SEP-1686 (Tasks, created 2025-10-20), can confirm that a connection is alive but cannot answer whether a specific request is still executing. The proposal noted that when a request stops sending progress notifications, the client cannot tell whether the server is doing expensive work or the request was lost. It described visibility into execution state as critical for operations where users need confidence that their work is progressing.